**Q: I work in procurement, and a colleague told me that people in my role already use Ramp Data and that big newspapers cite it. Is that right?**

That matches what the Ramp Data listing in the Claude marketplace says. According to the listing, Ramp Data is used by founders, procurement leads, researchers, investors, and policy analysts, so procurement leads are one of the five groups it names. The listing also says that Ramp Data is cited by leading publications like NYT, WSJ, and Bloomberg, "and more." Both statements are the listing's own claims. Claude users can access Ramp Data, a body of corporate spend data, through the Ramp Data MCP.